**Q: Android developer here. What mechanism does the Claude app use to talk to other apps? Something proprietary?**

It uses the standard ones. Claude for Android connects to your apps through the device's sharing system and intent system, the same secure methods used by all Android apps. A drafted message or email, for instance, reaches your messaging or email app through Android's sharing system, which is why that feature needs no permissions.

The integration is supported on all Claude plans and works with native and third-party apps for messaging, email, calendar, alarms, timers, location and maps. Two exceptions apply: Team and Enterprise members can't currently use the location tool, and Health Connect access is in beta on Pro, Max and Ultra only, for US users on Android 14 or later.